Enabling the header `resumption-2026-10-08` is no guarantee that every stopped Claude response can be continued with a token. If the follow-up request would overflow the context window, or would be larger than the request size limit allows, no token is issued. Compaction requests always go without one, short responses sometimes do, and further conditions can have the same effect. The missing value is the resumption token of Resumable Messages, which is in beta.